**Q: How many tools does the AppFolio connector for Claude have, and what are they called?**

One tool is listed. The AppFolio Realm-X connector's page in the Claude marketplace has a Tools section, and its only entry is `chat`. No separate tools are named for leasing, maintenance, accounting, or communications, although the listing says Claude can drive actions in AppFolio across all four of those areas. The same page describes the connector as letting Claude talk agent-to-agent with Realm-X and handle multi-step processes from prompt to completion, while `chat` remains the single tool name that it shows.